**Q: We're moving our plugin marketplace to a new source. Will Claude Desktop users keep the plugins they installed from it?**

They can, on Claude Desktop v3.6556.1 (2026-10-22) or later. That release changed the managed `allowedPluginMarketplaces` key so that moving an entry to a new source keeps its installed plugins under one condition: the new entry's `expectedName` is the old marketplace's name, and you set it in the same change that moves the source. Do not change the source first and add `expectedName` afterward.

There is an exception. Plugins that the marketplace takes from another repository are still uninstalled, even when `expectedName` is set correctly, so check which of your marketplace's plugins fall into that group before the move.